A huge repository can stay where it is during modernization, because passing `--source` creates a link at `legacy/<name>` and no files are copied. The option is given to `/code-modernization:modernize-preflight <name> --source <path to your code>`, the starting point for going one step at a time through Claude Code's Code Modernization plugin. The user picks `<name>`, a short label limited to letters, digits, `-` and `_`. Each command closes with a "next step" line, and `/code-modernization:modernize-status <name>` reports the current position and the exact command to paste whenever it is run.